# How to Turn On Tool Search in the Claude API (Python)

Tool search keeps a tool's definition out of what Claude reads until Claude looks that tool up. Use it when your agent has 10 or more tools and most of them aren't needed in every request.

**Step 1: Add the search tool.** Put Anthropic's `tool_search_tool_bm25_20251119` tool in your tools list. Claude uses it to look up your other tools.

**Step 2: Mark the tools Claude should look up.** Add `"defer_loading": True` to each of their definitions.

```python
tools = [
    {"type": "tool_search_tool_bm25_20251119", "name": "tool_search_tool_bm25"},
    {
        "name": "create_github_issue",
        "description": "Open an issue in a GitHub repository",
        "input_schema": {
            "type": "object",
            "properties": {"title": {"type": "string"}},
        },
        "defer_loading": True,
    },
]
```

In this Python list, the first entry is the search tool. The second, `create_github_issue`, is deferred, so its definition reaches Claude only after a lookup.

**Step 3: Leave your everyday tools unmarked.** Claude can't use a deferred tool until it has looked the tool up, so you pay for the saved tokens with a little speed. For a tool that Claude uses in almost every request, skip `defer_loading`. Anthropic's tool search documentation suggests keeping your 3 to 5 most-used tools loaded in this way.

**Step 4: Don't write anything extra for the loaded tools.** A tool whose definition has no `defer_loading` key is read by Claude in every request. Setting the key to false on those tools is unnecessary.